An agent in Claude Managed Agents (beta header `managed-agents-2026-04-01`) that consults its advisor, a stronger second model, too eagerly can run up the bill. Each consultation adds advisor tokens to the working model's own, individual consultations have no cap, and only the consulting turn bounds what they spend. The way to make such a habit pause at a known figure is a limit set when the session is created. A $5 limit is written as 500 cents in the Python SDK:

```python
budget={"type": "limit", "max_list_cost": {"currency": "USD", "amount": "500"}}
```

This session budget is an argument of `client.beta.sessions.create`.